A quality engineer notices that a model scoring well on standalone questions may still stumble once it has to use files and tools, and he needs a test plan that catches this. Balyasny Asset Management tests at both levels, Chief AI Officer Charlie Flanagan explained in a September 17, 2026 Anthropic interview. The firm evaluates a model on its own and inside its agentic environment, with the same tools, files and requirements its users have. It checks whether the model can plan the work, choose and use the right tools, find and analyze evidence, recover from errors, check its intermediate results and produce a grounded deliverable. The firm also looks for specific failure modes, such as numerical errors, missed coverage, unsupported conclusions and retrieval problems.